**Q: I usually just launch Claude Code from `~`. I've clicked through the trust prompt there several times, yet `claude -p` keeps complaining that `headersHelper` wasn't run. Why won't it stick?**

Your home directory is treated differently. When you accept the trust dialog there, Claude Code holds that trust for the current session only, so it never becomes the saved trust that an MCP server's `headersHelper` needs. Because the helper is a shell command, Claude Code skips it without saved trust, connects the server with its static `headers` alone, and prints `headersHelper not run` in non-interactive mode.

Work from a project directory you have trusted instead. Outside your home directory, accepting the dialog in an interactive session does save trust for that folder.